`/schedule`, typed in the Claude Code CLI, sets up a cloud scheduled task: a task that runs on a timer and suits work that should happen while your laptop is closed. The command requires a claude.ai login, not an API key. Two precautions come before leaving such a task running. First, protect `main` with a GitHub branch rule that the task can't bypass. Second, watch the first few runs of anything new before you trust it unattended.